A compliance analyst maintains the team's list of open gaps. A coworker ran a rule comparison that deliberately skipped the supplier policies, and the analyst worries that the tracker will now look more complete than it is.

Anthropic's policy-diff skill (regulatory-legal plugin, claude-for-legal repository) addresses the handoff. For a scope-limited diff, it tells Claude to pass a flag to the `gap-surfacer` skill: "This diff was scope-limited. Do not represent it as a complete compliance picture." The scope-limitation banner must appear verbatim on any gap tracker entry derived from that diff. Claude is also told to note what the exclusion means. The skill's own example fits this case: "Excluding vendor management means the diff will show 'no policy addresses vendor management' — which is worse than showing the gap."